**What precisely am I signing off on when I click "allow" for `./cleanup.sh`?**

Only the call's input. In a Claude Managed Agents session with async tools, where other calls keep running while one waits for your decision, a `user.tool_confirmation` doesn't cover the files, the shell's working directory or the shell's variables. Other calls can change all of those during the wait, so `cleanup.sh` may have different contents, or run in a different directory, by the time you allow it.

Two related effects are worth planning for. The agent can reach the same goal another way before you answer, so holding back your decision doesn't guarantee that the cleanup hasn't happened. Also, a call that you allow can start while an earlier call is still waiting for its own answer.